**`inferenceBedrockSsoRegion` and `inferenceBedrockSsoAccountId`**

`inferenceBedrockSsoRegion` (**AWS SSO region**) and `inferenceBedrockSsoAccountId` (**AWS SSO account ID**) are two of the settings for in-app AWS sign-in in Claude Desktop on 3P, which is Claude Desktop running on third-party inference. The first holds the IAM Identity Center home region. The second holds the 12-digit AWS account ID assigned to users in IAM Identity Center. Each is a string and has been available since version 1.6259.0. Neither applies when the inference provider is Bedrock Mantle, which ignores both.